`StructuredOutputModel` names the family of helper classes that the Anthropic PHP SDK supports for getting structured output from Claude. Two clients are exceptions. Through at least SDK 1.22.0, `MantleClient`, the Amazon Bedrock client, and `Foundry\Client`, the Microsoft Foundry client, don't take these classes. A structured output request sent through either of them has to carry a raw schema.